**Cowork sessions, unified chats and usage with no project**

A Cowork session started on claude.ai can generate usage with no project attached, and so can a chat in Chat and Cowork unified, which puts Cowork's features inside claude.ai chat. Usage that a session produces before someone adds it to a project is in the same state. The Usage and Cost Analytics API on Claude Platform (beta, `analytics-usage-cost-2026-08-24`) calls this unassigned usage. It contrasts with usage that had a project when it occurred, which remains under that project in reports grouped by `claude_project_id`.